**With transcript expiry at 28 days, I expected objects in our EFS bucket to be gone on day 28 exactly. Some are still there as old versions. Bug?**

That's expected. In an Enterprise Frontier Safeguards (EFS) bucket, an expired file first turns into a noncurrent version, and that version expires 3 days later. S3 also rounds each step up to the next midnight UTC and does the removal in the background, so it can lag.

The first period comes from the CloudFormation parameter `TranscriptsExpiryDays`, which accepts 1 to 28 and defaults to 28. Keep the default unless Anthropic gives you another number. Review summaries follow the same number of days, or `ReviewExpiryDays` (the review file period) when that is shorter.